# What Runs When You Run a Local MCP Server

Most security writing about the Model Context Protocol (MCP) deals with the protocol itself: OAuth flows, token handling, state handle hijacking and confused deputy attacks. MCP's guidance on local server security, in the 2026-07-28 version of the docs, addresses a separate threat model, which is the machine the server runs on. It applies to servers on a laptop or workstation that you or your organization's users control, typically launched over stdio. Protocol-level attacks fall outside it, as do hardening remote or hosted servers, attackers with physical access, and targeted nation-state attacks.

A local MCP server is code that you downloaded from the internet and that your host application (the MCP client) starts as an ordinary child process of your user account. No protocol-provided sandbox surrounds it. The process receives:

- your environment variables, including tokens and API keys
- read access to whatever your account can read, such as SSH keys, cloud credentials, browser profiles and your home directory
- write access to the files your account can write
- outbound network connections to any destination
- its full dependency tree, fetched at install time

MCP controls none of this access. The way you run the process controls it.

The transport does not narrow it either. Most local servers use stdio: the client spawns the server as a subprocess, and messages travel over stdin and stdout. Client and server then form one trust domain and hold the same privileges. Because a launched server already has code execution on the machine, there is no boundary between the two processes for a transport to enforce. The MCP SDKs deliberately assume full trust between stdio peers, and neither they nor the protocol defend one side against the other. The stdio transport is not a sandbox.